"The real issue is finding the image." That remark concerned clients who turn out 20,000 to 30,000 images per month and need everyone to be able to access and promote them. The requirement that followed was automatic generation of accurate and detailed metadata for images, working at scale and in multiple languages for a global client base. The speaker was Olivier Grenet, CTO and co-founder of Wedia, a digital asset management provider profiled in an Anthropic case study about its use of Claude.